Grafana Cloud, Elastic and Langfuse are the partners for Claude OpenTelemetry traces whose descriptions use the words open or open source. Grafana Cloud is a fully managed open observability platform. Elastic is observability built on open source. Langfuse is an open-source platform for agent observability and evaluation. Each accepts the OpenTelemetry Protocol (OTLP), which lets it receive traces, the full records of individual requests, from the Claude API and the Anthropic SDK.